**Q: I'm new to defamation work and using Anthropic's litigation-legal plugin to chart a libel claim. Does the template flag anything that changes from state to state?**

It flags three things. The defamation template in the plugin's claim-chart skill warns first that per se / per quod distinctions vary by jurisdiction; this touches the damages element, where the template notes that per se categories may obviate special damages. Second, some states require a retraction demand as a precondition. Third, anti-SLAPP statutes in many states change the burden at an early stage. The template's four elements (false statement of fact, publication to a third party, fault, and damages) are only a baseline, so check them against your jurisdiction's pattern jury instruction or governing statute before mapping.